The MCP Agents Interest Group plans to publish an evaluation of whether the Model Context Protocol (MCP) needs an Agents Extension to complement Tasks. Documented use cases and relevant prototype evidence support the evaluation. Based on it, the group takes one of three steps: it recommends evolving Tasks, recommends an Agents Extension, or documents how existing MCP primitives are sufficient.